Among the things the grow-pipeline skill in Anthropic's small-business plugin tells Claude to avoid is padding the prospect list. The skill, which builds a ranked list of named prospects for a business owner, reasons that forty researched rows the owner will actually call beat five hundred scraped ones the owner bounces off. It ranks research and usability above the raw count of rows.